A single-value type assertion, `x.(T)`, is flagged as Important by the review rules in `REVIEW.md` of anthropics/anthropic-sdk-go (the Anthropic SDK for Go) when it is applied to an interface value whose concrete type the SDK doesn't control. The rules give `http.DefaultTransport` as an example, since callers can replace it. The required alternative is the `, ok` form:

```go
v := x.(T)     // flagged when the SDK doesn't control the concrete type
v, ok := x.(T) // use this form
```